# Glossary: Terms for Comparing Claude Sonnet 5 with Current Claude Models

**Context window.** The legacy model Claude Sonnet 5 and the current Claude Fable 5.2, Claude Opus 5.6, Claude Sonnet 5.6 and Claude Haiku 5.5 each hold 1M tokens, and each has a 128K maximum output on the synchronous Messages API.

**Tokenizer.** Word estimates depend on it. The current tokenizer, which debuted with Claude Opus 4.7, fits around 555k words or 2.5M Unicode characters into 1M tokens. Models older than that fit about 750k words.

**Adaptive thinking.** The model chooses how much to think, guided by effort. It is always on for Fable 5.2, Opus 5.6 and Sonnet 5.6. Haiku 5.5 and Sonnet 5 also use adaptive thinking.

**Default effort.** This is the value `effort` takes on the Claude API when unset. It is `high` for Sonnet 5 and Fable 5.2, and `medium` for Opus 5.6, Sonnet 5.6 and Haiku 5.5. Sonnet 5 also defaults to `high` in Claude Code, and developers can select a level for each workload.

**Reliable knowledge cutoff.** Up to this date a model's knowledge is at its most extensive and dependable. Sonnet 5 has January 2026, matching its training data cutoff. Fable 5.2 and Haiku 5.5 have June 2026, and Opus 5.6 and Sonnet 5.6 have October 2026.

**Price per MTok.** Base input / output cost per million tokens is $8 / $40 for Fable 5.2, $4 / $20 for Opus 5.6, $2 / $10 for both Sonnets, and from $0.10 / $0.50 for Haiku 5.5.

**Cache read rate.** No single percentage of base input price covers all models. Sonnet 5 charges 10%; Opus 5.6, Opus 5.5, Sonnet 5.6 and Sonnet 5.5 charge 5%; Fable 5.2, Fable 5.1, Claude Mythos 5.2 and Claude Mythos 5.1 charge 2.5%.